**`completed_at` in an Academy Enrollment**

`completed_at` is the RFC 3339 timestamp of when a member completed a Claude Academy course. It appears inside the `status` object of an Academy Enrollment whose status type is `completed`, and it is null when the date is not known. Enrollments come from the Claude API's List Academy Enrollments endpoint, which accepts an Admin API key with `read:academy` and serves only Claude Enterprise organizations without HIPAA readiness enabled.

```json
"status": {
  "type": "completed",
  "completed_at": "2026-12-08T18:04:10Z"
}
```